**Checklist for a 403 Forbidden from Compliance API directory calls?**

*Writing a runbook. What should on-call look at first?*

Have them check two things.

1. **The key prefix.** The directory endpoints of the Compliance API accept only Compliance Access Keys, which begin with `sk-ant-api01-`. A request authenticated with an Admin API key, which begins with `sk-ant-admin01-`, gets 403 Forbidden.
2. **The scopes on the key.** List organization users (`GET /v1/compliance/organizations/{org_uuid}/users`) requires `read:compliance_user_data`. A Compliance Access Key without that scope gets 403 Forbidden there, even if it carries `read:compliance_org_data`.

If the prefix is wrong, the caller needs a Compliance Access Key in place of the Admin API key. If a scope is missing, the lasting fix for directory enumeration is a key created with both scopes.